**A walkthrough I read says to open Organization settings > API and enable the Compliance API there. We're a Claude Platform customer. Do we follow that?**

No. That procedure, in which the Primary Owner turns the API on and a key is made with "+Create key", is for Claude Enterprise organizations. Claude Platform customers do have access to the Claude Compliance API, but to set up an integration with a security or compliance platform you contact your Anthropic sales team. The Compliance API documentation on Claude API Docs is also worth reviewing. Know the scope before you call: for Claude Platform, the API provides activity feed events, and conversation content (prompts and model responses) is not available.